The Claude for Manufacturing custom-connector skill, part of an Anthropic plugin, has defined outputs for the middle of its access ladder. At Tier 3, the API wrapper, it produces the API assessment, the scoped surface design, the generated wrapper code, the field mapping and deployment instructions, and an engineer reviews, deploys and hosts the wrapper. At Tier 4, the database view, it produces the view definition or SQL, the field mapping and an access request to hand to the DBA (database administrator). The customer's DBA creates the view and grants read access.